**Checking the pairing when a channel reports a compliance block**

A Slack workspace linked to the wrong Claude organization, a trial one for instance, is subject in its channels to that organization's compliance configuration. Re-pairing to the correct organization first needs an Owner in the wrongly paired organization to revoke the pairing, a step that irreversibly deletes the workspace's Claude data. The pairing is worth checking whenever a channel mention in Claude Tag returns "Claude isn't available for organizations with restricted compliance settings."